The `research-start` skill in Anthropic's legal-clinic plugin handles statutory starting points with caution. Claude is told to list statutes that are likely relevant and to state explicitly that they are likely, not confirmed. The list is marked UNVERIFIED, and the skill's example ends with this instruction to the student:

```
[VERIFY each citation is current and correct — codes get renumbered]
```